**Troubleshooting: A Denied Tool Call Still Runs in the Claude Tool Runner**

**Symptom.** An agent built on the beta tool runner in the Claude Python or C# SDK asks a user whether a tool such as `send_email` may run. The user says no, the loop code supplies its own `tool_result`, and the email is sent anyway.

**Background.** This code attempts a take-over, which is a way to deny a call from the runner's loop. You inspect the tool call in the message that the runner yields, then send the assistant message yourself along with a `tool_result` for every call in it. You also limit the number of turns. Only some SDKs stop the function this way.

**Cause.** Python and C# still execute the tool function after a take-over. The Python call below adds the messages but does not prevent execution:

```python
runner.append_messages(message, tool_results)
```

`runner.PushMessages(...)` in C# has the same limitation. Go offers no take-over at all, and its `AppendMessages` does not act as one.

**Fix.** Move the approval check into the tool function. When the user refuses, return a "user declined" result and skip the action. In C# the check belongs in `Run`, and in Go it belongs in the tool's handler. Gating inside the function works in every SDK, so it is also valid in TypeScript, Java, Ruby and PHP.

**Alternative.** Switch to a manual agentic loop, in which your own code executes the tools. The manual loop is the recommended approach for human-in-the-loop approval.